**The dd-meeting-prep Skill: Purpose and Shape**

Anthropic's GitHub repository anthropics/financial-services contains a private-equity vertical plugin, and one of its skills is `dd-meeting-prep`. A skill here is a set of written instructions that Claude follows for a particular kind of work, and this one prepares a user for due diligence meetings. It covers management presentations, expert network calls, customer references and advisor sessions. For these it generates three kinds of material: targeted question lists, benchmarks to reference, and red flags to probe.

The skill is intended for use before any diligence meeting or call. Its description lists the phrases that trigger it: "prep for management meeting", "diligence call prep", "expert call questions", "customer reference questions" and "meeting prep for [company]".

Work proceeds in five steps. Claude first gathers the meeting context, then generates a question list, then provides benchmarks and context, then flags red flags to probe, and finally produces the output.

That output is a one-page meeting prep document in six parts:

1. **Meeting logistics**: who, when, where and duration.
2. **Objectives**: the top 3 things the user needs to learn from the meeting.
3. **Question list**: prioritized, grouped by topic, with the must-asks starred.
4. **Benchmarks**: key numbers to reference.
5. **Red flags**: specific items to probe.
6. **Follow-up items**: what to request after the meeting.

The repository's README states that nothing in it constitutes investment, legal, tax or accounting advice, that its agents draft analyst work product for review by a qualified professional, and that the user is responsible for verifying outputs.